Fatima's research lab has a Python app where scientists choose a Claude model from a dropdown before asking it to tidy their analysis scripts. She has been editing the file-tool declaration by hand whenever someone picks a different model.

A small function removes that chore. Claude's text editor tool needs a schema stub, a `type` and `name` pair sent with Claude API requests, and the pair depends on the model. The Claude Academy course "Building with the Claude API" picks it by model name:

```python
def get_text_edit_schema(model):
    if model.startswith("claude-3"):
        return {
            "type": "text_editor_20250124",
            "name": "str_replace_editor",
        }
    else:
        return {
            "type": "text_editor_20250728",
            "name": "str_replace_based_edit_tool",
        }
```

Fatima passes the dropdown's value to `get_text_edit_schema` and includes the result in the request. Names starting with `claude-3` get the first stub, and all other names get the second.